**Policy blocks the list of saved sessions**

A help desk ticket reaches Ingrid, who manages Claude Desktop for her company. An analyst tried to reopen earlier work on a remote server with `/resume` in an SSH remote session, and instead of the list of saved Claude Code sessions saw `Your organization's settings don't allow resuming sessions from this host or folder.`

Ingrid has three things to check:

- `sshHostAllowlist`, the list of hosts that the device may connect to, allows the host. It must list the `HostName` that the device's `~/.ssh/config` resolves the host to, because an entry that lists only an alias doesn't allow it.
- `allowedWorkspaceFolders`, which restricts workspace folders, allows the folder.
- The credential kind works on a remote host.